**One good address and one bad one**

Kenji administers DNS for a small design studio. The hostname of the studio's MCP server returns two addresses, a public one and `192.168.1.20` for the office. He expects claude.ai to pick the public one, but the connector fails.

Claude requires every returned address to be globally routable, so a mix of public and non-public addresses is rejected. For a claude.ai connector, Claude refuses the connection when the hostname resolves to any of these:

- a private address in `10.0.0.0/8`, `172.16.0.0/12`, or `192.168.0.0/16`
- a carrier-grade NAT address in `100.64.0.0/10`
- a loopback or link-local address
- a combination of public and non-public addresses

Kenji's office address falls inside `192.168.0.0/16`, so the whole connection is dropped before any HTTP request goes out. The hostname must return only globally routable addresses for the connector to connect.